Dwayne Tan teaches a machine learning course and warns students that a fix can merely memorize the examples it was shown. He looked for a case where someone checked for that, and found one in Anthropic's account of hardening the classifier behind Claude Code's auto mode, which reviews tool calls in place of permission prompts. After Anthropic strengthened it against attacks supplied by Apollo Research, Apollo re-tested on a separate held-out attack set that Anthropic never had access to. Auto mode caught about half of the attacks it had previously missed, and the cost was missing about 2% of attacks it had previously caught. Because Anthropic could not tune against the held-out set, it says the result suggests the hardening generalizes to new attacks rather than patching the specific ones Apollo shared.